# Decision guide: which input should a Claude Approvals rule use?

Claude Approvals, in public beta for organizations on Team and Enterprise plans, decides who must approve a pull request from rules. Each rule can rest on paths, facts, or classifiers, and the question being asked determines the right one.

**Is the question about which files changed?** Use paths.

**Is it about the pull request itself?** Use facts, which cover details such as who opened the pull request and how many lines it changed.

**Does neither express it?** Use a classifier: a named question about the change, with a defined set of answers that a rule can depend on. A typical use is requiring one approver in place of two when the change is rated low risk. The remaining choice is which classifier.

| The rule needs to know | Classifier |
| :- | :- |
| Whether Code Review passed | `claude/code_review` |
| How severe Code Review's open findings are | `claude/code_review.severity` |
| How much changed since an approval or an earlier answer | `claude/diff` |
| The answer to the team's own question | A custom classifier |

`claude/code_review` and `claude/diff` are prebuilt by Anthropic and come with Claude Approvals, so naming one in a rule's condition is enough to use it. `claude/code_review` has two answers. It says `pass` when a review finished with no Important finding open, and `fail` when a review finished with one open. A rule that needs more gradation can read `claude/code_review.severity`, whose value is `none`, `minimal`, or `high`.

A custom classifier takes more setup. It lives on the default branch as a folder, `.claude/classifiers/<name>/`, containing a `def.yml` file. That file puts the question for the model in `prompt` and the answers that the model can pick in `outputs`.